**SEP-3415: policy evaluation**

Policy evaluation is one of the governance hooks in SEP-3415, the Model Context Protocol (MCP) Events extension proposal created 2026-10-05. Clients SHOULD support evaluating policy in the gap between two moments: when an event is received and when an action is executed. The extension does not define how policies are written. The choice of policy language is treated as an application concern that lies outside the protocol.